Anthropic has no access to a user's app store account information and cannot change it. As a result, when the App Store or Play Store reports to the Claude mobile app that a user is under 18, Anthropic is unable to correct that age, even if it is wrong. A user who believes the reported age is incorrect needs to contact the appropriate support team for their device.